Only two groups of plugins can have their analytics rows and feature marks served in Claude Code: those bundled with the CLI and the official ones. Every other caller's rows and marks are refused. The plugin that applies this rule exists solely on builds where Claude Code's own analytics are switched on, and on each such build the CLI puts it in place itself. That plugin is the `telemetry` mod.